To give PingOne an application that represents Claude for single sign-on, an admin opens the PingOne admin console and follows Connections → Applications → + Add Application. The type to pick is "SAML Application," the name to enter is "Claude," and clicking "Configure" finishes this step. PingOne setup for Claude calls the result the application connection.